**Need a nightly job for MCP tunnel certs that only acts in the last 30 days. Do I script the date math myself?**

No script is needed, because one flag handles the threshold. For MCP tunnels on Claude Platform (research preview), pass `--renew-before=720h` to `setup renew-cert`:

```
docker compose run --rm setup renew-cert --output dir:/path --renew-before=720h
```

The value 720 hours equals 30 days. While the server certificate has more than 30 days of validity remaining, the command is a no-op, which makes it safe to run on a fixed schedule such as nightly. Keep the flag in the job: its default of `0` renews on every run. `--output` is required when the command runs outside a Kubernetes pod.